Restarting open Claude Code sessions is what it takes for a newly added managed MCP file to apply in full. Without a restart, Claude Code 2.1.326 may apply it at the next check, but that is not guaranteed and is not the complete effect. This behavior concerns a file added while a session is already running, named `managed-mcp.json`.